**Need the exact `tools` entry for Claude Managed Agents: toolset enabled, no fetching pages, no searching. TypeScript.**

Put this object in the `tools` array that you pass to `client.beta.agents.create`:

```typescript
{
  type: "agent_toolset_20260401",
  default_config: { enabled: true, permission_policy: { type: "auto" } },
  configs: [
    { name: "web_fetch", enabled: false },
    { name: "web_search", enabled: false },
  ],
}
```

`default_config` enables the toolset and sets its permission policy, while the two named entries in `configs` turn off the web tools, `web_fetch` and `web_search`.

Plan for the `auto` policy before you run it. Under `auto`, a tool call can pause for approval, which your event-stream loop has to answer. The answer is `deny` when nobody is watching the run, and a blanket `allow` for all paused calls is never appropriate.